**File checkpointing covers file content only (Claude Agent SDK)**

File checkpointing in the Claude Agent SDK tracks modifications made through the Write, Edit, and NotebookEdit tools and lets an application rewind files to an earlier checkpoint. Its scope is file content only. Calling `rewindFiles()` in TypeScript or `rewind_files()` in Python doesn't undo directory operations: a directory that was created, moved, or deleted during the session stays created, moved, or deleted after the rewind.